# Troubleshooting: Claude for Desktop shows no MCP elements after adding a Java server

**Symptom.** You built the Spring AI Java MCP weather server and tried to add it to Claude for Desktop, but no Model Context Protocol (MCP) elements appear in the app.

**What the symptom means.** Claude for Desktop hides its MCP interface until at least one server has a proper configuration. Go through these checks in order.

**Is the app current?** Testing a local server calls for the latest version of Claude for Desktop. The installer is at https://claude.ai/download, and an existing installation should be updated.

**Did you edit the right file?** The settings live in `claude_desktop_config.json`, and its folder depends on the operating system. With VS Code installed, these commands open it:

```bash
# Linux
code ~/.config/Claude/claude_desktop_config.json

# macOS
code ~/Library/Application\ Support/Claude/claude_desktop_config.json
```

```powershell
# Windows
code $env:AppData\Claude\claude_desktop_config.json
```

The file may not exist yet. In that case, create it yourself.

**Is the entry under the right key?** Every server definition goes inside the `mcpServers` object.

**Is the JAR path absolute?** The configuration needs the full path to the server, so `target/mcp-weather-stdio-server-0.0.1-SNAPSHOT.jar` is not enough. Windows users write each backslash twice in the JSON:

```json
"C:\\ABSOLUTE\\PATH\\TO\\PARENT\\FOLDER\\mcp-weather-stdio-server-0.0.1-SNAPSHOT.jar"
```

**Did you restart?** Saving the file is followed by a restart of Claude for Desktop.

**Does the client support the protocol version?** The Java server uses MCP version 2025-11-25, the version supported by the latest stable Java SDK release. Clients that support that version can connect, and clients limited to 2026-07-28 cannot.